**After my refactor, the subagent's output never reaches Claude Fable 5.1. The launch call comes back right away now. What did I miss?**

The delivery step is missing. In a harness that lets the Claude Fable 5.1 lead agent keep working, the tool that starts a subagent returns immediately, so that call can't carry the finished work. The result travels separately: once the subagent's result is ready, your harness passes it to the lead in a later `user` message. Suppose the lead sends a subagent off to write a parser and moves on to editing tests. When the parser work is done, your code puts that result in a subsequent `user` message. Also give the lead a separate tool it can call to wait for a result.